The `fullscreen` display mode is what an MCP App (an interactive interface that appears in a Claude conversation) reads in two different placements: true full screen and Claude's side panel. The side panel holds the app beside the conversation on web and desktop, where available, and reports that same mode value. Because one value covers both placements, the app should base its layout on the size of its container and not on the display mode.